Once a user has described what they want to build in Voiceflow, the work can involve creating or extending agents and playbooks, picking the right architecture, and connecting routing and tools. Claude's Voiceflow plugin assigns these jobs to a single skill, which is meant to come into use only after that description has been given. In the claude.com marketplace listing, the skill is named voiceflow-build.